**Exact lookups versus exploration in the fraud skill's reference data**

Exploring reference data and citing it are handled differently in the anthropics/healthcare fraud-detection skill. For exploration, the Discovery and Synthesize agents can grep raw files or spend far fewer tokens for equal discoverability by running:

```
duckdb … -c "DESCRIBE t; SELECT * LIMIT 5"
```

Citation calls for one exact, indexed row, not a grep through 50 MB. Detectors, `source-row.js` and whatever else gets cited therefore go to DuckDB through the `query()` function in `duck.js`.